Whether a person can invite Claude to a video call depends on the plan and the admin. An Enterprise organization needs an admin to switch the capability on, and that admin can cover the whole organization or only a part. A Team organization has it from the start unless an admin disables it. Anthropic set these defaults for Claude Meetings in its November 12, 2026 beta announcement.